**Decision guide: does the task go to Claude or stay with the team?**

The chapter "The new operating model" in Anthropic's guide "The AI investment firm" offers a way to sort work. Anthropic holds that every team in a financial firm spends its day on routine work and on decisions that need human input. People handled both before AI, and now Claude can take on the routine work while people focus on decisions and on work requiring judgment. The cases below apply the guide's assignments to four of its seats, or functions at the firm.

**If the task sits in trading and execution (front office),** give it to Claude when it is pre-market prep, parsing dealer runs or fill forensics. Keep it with the team when it concerns pricing, hedging or when to step in.

**If the task sits in compliance and legal (middle office),** Claude takes alert case prep and first-pass reviews. Negotiation belongs to the team, and so does the call on each case.

**If the task sits in investor relations (back office),** questionnaires, letters and meeting prep are Claude's. The investor relationships themselves and the messaging remain with people.

**If the task sits in engineering, data, and security (back office),** route migrations, tests, code review and alert triage to Claude. The team decides architecture and what ships.

Alerts come up in two of these seats under different names. Compliance and legal lists "alert case prep," while engineering, data, and security lists "alert triage," and the guide places both on Claude's side.